**Q: I'd assume Shopify treats Sidekick as a nice extra, so a bit of downtime is no big deal to them. Fair?**

No. Andrew McNamara, Shopify's Vice-President & Head of Machine Learning, said the opposite in Anthropic's Shopify case study: "Resiliency and uptime are so critical." He linked availability of Sidekick, Shopify's AI commerce assistant, to what happens to a merchant's business: "If we're delaying a merchant's first sale because Sidekick isn't there for them, we take that very seriously." The case study calls the combination of Claude's capabilities and Google Cloud's infrastructure critical to maintaining the availability merchants depend on, while Sidekick continuously improves through rapid model updates.